A hobbyist investor starts the app and sees his key flagged as missing. Later, his first company analysis dies within moments. Anthropic's Research Desk workshop, built on Claude Managed Agents, lists likely causes for both.

The API credential and the EDGAR identity are read from the server's environment. The EDGAR identity is the contact email that the SEC's EDGAR system requires on automated requests. If **Setup** shows either as missing, he sets `ANTHROPIC_API_KEY` and `EDGAR_IDENTITY` in `.env.local` and restarts the server:

```bash
npm run dev
```

An analyst session that fails immediately usually has an EDGAR identity problem, because the SEC rejects anonymous requests, or a networking problem. To find out which, he follows the session's link to the Claude Console and opens its first error event.